**Worked example: network-related setting changes**

The Claude Compliance API reports organization setting changes as `ClaudeOrganizationSettingsUpdated` activities from `GET /v1/compliance/activities`. The illustrative `updates` array below collects four network-related entries.

```json
[
  {"type": "code_execution_network_egress_enabled",
   "previous_value": false, "current_value": true},
  {"type": "code_execution_domain_allowlist_template_changed",
   "previous_value": "package_managers", "current_value": "custom"},
  {"type": "code_execution_domain_allowlist_changed",
   "previous_value": null, "current_value": ["example.com"]},
  {"type": "claude_science_managed_network_allowlist_enabled",
   "previous_value": false, "current_value": true}
]
```

Entry one is the code execution network access setting. Its values are booleans, and here it went from `false` to `true`.

Entry two is the code execution domain allowlist template, which moved from `"package_managers"` to `"custom"`. The other values this field can hold are `"full_egress"`, `"unspecified"` and null.

Entry three is the code execution domain allowlist itself. Both of its value fields are arrays of strings or null, and in this example the earlier value is null while the later value contains one string. The template and the allowlist have similar names but different types, one a single string and the other an array, so a prefix match on `code_execution_domain_allowlist` would mix the two.

Entry four also mentions an allowlist, yet it belongs to a different product, the standalone Claude Science desktop app. It holds a boolean or null, not a list. The setting determines whether the organization manages the app's network allowlist instead of each member managing their own, and in this example organization management was switched on.